**Has the work item been claimed yet?**

Picking a worker method for self-hosted Claude Managed Agents (beta) depends on who takes work off the queue. If a poller has already claimed the item, the per-session secret has to be delivered by you, either in the `ANTHROPIC_WORK_SECRET` variable or as an argument named `work_secret` in Python, `workSecret` in TypeScript, and `WorkSecret` in Go. That case calls for `handle_item()` (`handleItem()` in TypeScript, `HandleItem()` in Go). If one process should both claim and execute sessions, the worker moves the secret itself, and the method is `run()` (`Run()` in Go). Both belong to the SDK class `EnvironmentWorker`.